**Rank these by price for me: Fable 5.2, Opus 5.6, Opus 4.7, Sonnet 5.6, Haiku 5.5. Do cheaper ones get less room?**

From most to least expensive, by base price per million tokens:

| Model | Input | Output |
| :--- | :--- | :--- |
| Claude Fable 5.2 | $8 | $40 |
| Claude Opus 4.7 (legacy) | $5 | $25 |
| Claude Opus 5.6 | $4 | $20 |
| Claude Sonnet 5.6 | $2 | $10 |
| Claude Haiku 5.5 | from $0.10 | from $0.50 |

The legacy Claude Opus 4.7 sits above the current Claude Opus 5.6, and the Claude Haiku 5.5 figures are starting prices.

Paying less does not shrink the limits. All five models have a 1M-token context window and a maximum output of 128K tokens on the synchronous Messages API.